**Q: I watched a description of Anthropic's long-horizon agent demo and got curious about the app it ends up writing. What does Canopy's API look like?**

Canopy, the demo app that the agent in the archived riv2025-long-horizon-coding-agent-demo builds, exposes a REST API through API Gateway and Lambda. Its specification, `BUILD_PLAN.md`, sets out expected endpoints for projects, issues, sprints and comments, including:

```
POST /projects
GET /projects
GET /projects/{id}
PATCH /projects/{id}
POST /projects/{id}/issues
GET /projects/{id}/issues
PATCH /issues/{id}
POST /projects/{id}/sprints
PATCH /sprints/{id}
POST /issues/{id}/comments
```

All request and response types are defined as Zod schemas in the `shared/` package, which is part of the code that the agent generates.